**`content` of a progress update (async tools, Claude API)**

The `content` of a progress update, a late `tool_result` with `"status": "running"`, follows two rules. It says in words that the work hasn't finished. It also contains only new output, meaning nothing that an earlier result for the call already gave Claude. The job ID is the one item that is repeated. `Job 12: 120 of 228 tests done so far. FAILED test_login` fits: it names the job, signals with "so far" that more is coming, and reports fresh output.